Webflow provides built-in tools to build, manage and optimize websites. Anthropic included it among the tools for marketing and creative work in its November 4, 2026 announcement of new Claude Marketplace listings. As described there, Webflow helps marketers, designers, developers and agents make changes, and it has controls and governance built in.